**Q: I set up the Claude review workflow a long while ago and haven't touched the file since. What do I change to bring it up to date?**

Check when the file was made. A Claude Code GitHub Actions review workflow file made before v2.1.229 is updated with two additions:

1. Add `--comment` to the file's `prompt` line.
2. Add the `claude_args` line from the review example in the Claude Code GitHub Actions documentation.

That same review example shows how `--comment` appears on the `prompt` line, so keep it open while you edit and copy both pieces from it. These instructions apply to the pull request review workflow, and only to files made before v2.1.229.